**Which part of the request broke the cache?**

Three people changed a travel-booking bot in one week. One switched a speed setting, one reworded the instructions, and one sorted the tool list alphabetically. Cached prompts stopped being reused, and team lead Tomás needs to know whose change is responsible.

Cache diagnostics in the Claude Messages API name the part that differs from the previous request, the one identified by `diagnostics.previous_message_id`. Tomás reads `diagnostics.cache_miss_reason.type` in the response:

- `model_changed`: the request's `model` or `speed` differs, so the speed switch shows up here even with the same model.
- `system_changed`: the `system` differs, which points to the reworded instructions.
- `tools_changed`: the `tools` differ, for example because tools were added, removed or reordered, so sorting alone can cause it.

Each of these three types also includes `cache_missed_input_tokens`, the approximate number of input tokens that would otherwise have been read from cache.